`thinking-display-updates-2026-08-18` is the beta that makes `thinking.display: "updates"` valid. When the beta is absent, the request is rejected because `"updates"` counts as an unknown `display` value. The Claude API, Claude Platform on AWS, Amazon Bedrock, Vertex AI and Microsoft Foundry all offer it in beta, and each platform has its own way of passing the value. Supported models are Claude Fable 5.2, Mythos 5.2, Fable 5.1, Mythos 5.1, Fable 5, Opus 5.6, Opus 5.5, Sonnet 5.6 and Sonnet 5.5 (with adaptive thinking).